**Vercel Sandbox and the need for external state**

Vercel Sandbox has no tag API and no get-by-name API, according to the Vercel self-hosted sandbox quickstart in anthropics/claude-quickstarts. As a result, reusing a sandbox from one webhook delivery to the next requires state kept outside the sandbox service. The quickstart, which runs each managed-agent session in a Vercel Sandbox started by a webhook function, keeps that state in a Vercel KV store. Attaching the store is optional.